**Q: How should files be named under the applying-brand-guidelines sample rules?**

The skill's sample REFERENCE.md, in Anthropic's claude-cookbooks repository, defines one standard format for documents of the fictional Acme Corporation:

```
YYYY-MM-DD_DocumentType_Version_Status.ext
```

A name starts with the date, followed by the document type, the version and the status, all joined by underscores, and ends with the file extension. The three example names use FINAL, DRAFT and APPROVED as status values:

```
2025-01-15_QuarterlyReport_v2_FINAL.pptx
2025-01-15_BudgetAnalysis_v1_DRAFT.xlsx
2025-01-15_Proposal_v3_APPROVED.pdf
```

In all three, the version is written as a lowercase v plus a number, and the status is in capitals.